Two colleagues at a publishing house have written down their department's negotiating rules. Helen works in Anthropic's desktop application, while Daniel works in Claude Code, and neither is sure where to put the rules so that their AI contract tool will pick them up.

Anthropic's Legal Productivity Plugin, from the GitHub repository anthropics/knowledge-work-plugins, reads an organization's negotiation playbook, risk tolerances and standard terms from a local settings file named `legal.local.md`. The right location depends on the product.

Helen uses Cowork, Anthropic's agentic desktop application. She saves `legal.local.md` in any folder she has shared with Cowork via the folder picker, and the plugin finds it automatically. Daniel, in Claude Code, saves the file in his project's `.claude/` directory, giving the path `.claude/legal.local.md`. The file name is the same in both cases.